For an onboarding wiki, an engineer at a drone-mapping company is drawing a table of what the company's own encryption key covers at Anthropic. She marks each alert receiver as "fully covered" and asks a teammate to confirm.

The row needs more detail. Those receivers are organization webhook endpoints (beta on the Claude API), and Anthropic stores them in the organization's default workspace. When that workspace uses a customer-managed encryption key, a key kept in the company's own key management service, Anthropic encrypts exactly three values of an endpoint with it: `name`, `description`, and the signing secret used to verify deliveries. Other fields, `url` among them, are not encrypted with that key.

The table also needs a footnote for older endpoints. On one created before the key took effect, each of the three values remains under Anthropic's key until a later request encrypts it.